**What happens to saved work when a model leaves the list**

An administrator at an insurance firm wants to trim the models offered in the company's third-party (3P) deployment of Claude Desktop. She hesitates because an actuary's weekly scheduled task was saved on one of the models she plans to remove.

The `inferenceModels` setting holds that list, and Claude Desktop v5.1231.0 (2026-11-10) settled this case. Sessions and scheduled tasks saved on a model that `inferenceModels` doesn't list were changed to run on the default model, which is the first model in the list.

The actuary's task will run on whichever model sits in first position. Before removing entries, she puts the model she wants as the default at the top of `inferenceModels`.